**Q: Claude Code crashed at launch and the exit message says something about the classic renderer next time. A colleague's crash message didn't have that part. Why the difference?**

Claude Code adds a second sentence to its unrecoverable interface error message only when the terminal interface failed while the fullscreen renderer was starting:

```text
Claude Code exited after an unrecoverable interface error (<error>). It happened while the fullscreen renderer was starting, so the next launch will use the classic renderer (CLAUDE_CODE_DISABLE_ALTERNATE_SCREEN=1 forces that any time).
```

Your colleague's error came at some other point, so the message had the first sentence alone. Although the text says the next launch uses the classic renderer, what the next launch actually does depends on how you turned fullscreen on. To force the classic renderer at any time, set `CLAUDE_CODE_DISABLE_ALTERNATE_SCREEN=1`.